A message with `role: "system"` can be placed mid-conversation in the `messages` list of a Claude Messages API request. Two conditions describe its availability. It works without a beta header, so the request needs no opt-in of that kind. It is also limited by model: only models that support mid-conversation system messages allow it. The first message in the list must still be `user`.